# The Botanical Garden Theme in Anthropic's theme-factory Skill

Anthropic's GitHub repository anthropics/skills holds skills for Claude. A skill is a folder of instructions, scripts and resources that Claude loads dynamically to improve its performance on a specialized task. One of these folders is the theme-factory skill, and among its themes is Botanical Garden, defined in the file `skills/theme-factory/themes/botanical-garden.md`.

The file opens with a one-line description: "A fresh and organic theme featuring vibrant garden-inspired colors for lively presentations." It then sets out a color palette and a pair of typefaces.

## The palette

Botanical Garden has four colors, each given a name, a hex code and a short description.

| Color | Hex code | Description |
|---|---|---|
| Fern Green | `#4a7c59` | Rich natural green |
| Marigold | `#f9a620` | Bright floral accent |
| Terracotta | `#b7472a` | Earthy warm tone |
| Cream | `#f5f3ed` | Soft neutral backgrounds |

Two of the four descriptions name a role. Marigold is called an accent, and Cream is tied to backgrounds. Fern Green and Terracotta are described by their character, the first as a rich natural green and the second as an earthy warm tone.

## The typography

Both typefaces in Botanical Garden carry the DejaVu name. Headers are set in DejaVu Serif Bold, and body text is set in DejaVu Sans. The theme therefore pairs a bold serif face for headings with a sans face for running text.